Once you hold an access token with the `org:admin` scope, how does it reach your client? For customer-owned storage setup on Google Cloud Storage, part of Enterprise Frontier Safeguards (beta) on Claude Platform, you hand it over through the environment. The method doesn't change between the `ant` CLI and the Python, TypeScript, C#, Go, Java, PHP, Ruby or Rust SDK. First confirm that `ANTHROPIC_API_KEY` isn't set, because an API key there would be sent in the token's place. Then set the token as the value of `ANTHROPIC_AUTH_TOKEN`.